A ledger of what a user owes, what other people owe that user, and loose ends that nobody owns is how one Claude marketplace plugin presents open commitments recovered from Grain meetings. A user who asks about their action items or promises is among the cases it is intended for. According to the listing for Meeting Memory by Grain, the component that produces this ledger is what-do-i-owe.